Independent scoring is how the grader in Claude Managed Agents (beta) treats a rubric, the markdown criteria for an outcome (a session's target result): each criterion is scored on its own. A vague line such as "The data looks good" therefore produces noisy evaluations. Write criteria that are explicit and gradeable instead, for example "The CSV contains a price column with numeric values."